**A limit menu appeared in Claude Code that I didn't ask for**

*Question:* I hit my usage limit and a menu popped up in my terminal offering to wait, add credits, or upgrade. I never typed a command. What triggered it?

*Answer:* Claude Code did. That is the `/rate-limit-options` menu, and Claude Code can open it on its own when you hit a usage limit at your own terminal. You can also bring it up yourself by typing `/rate-limit-options`.

The menu lists ways to keep working when a claude.ai usage limit blocks a request: continue automatically once the limit resets, add usage credits, or upgrade the plan. It requires a claude.ai subscription, and the wait-and-continue rows require v2.1.234 or later.